If Claude Desktop's bootstrap fetch is turned away by a Claude apps gateway, the gateway's audit stream shows both who was rejected and why. The recorded reason is `no_policy_matched`, `policy_not_opted_in`, or `not_configured`, and the identity of the user appears alongside it. An administrator finds these records in the log aggregator under the event name `desktop_bootstrap.denied`.